**The Linked billing rules keep making exceptions for some organizations. We get a bill from Anthropic instead of topping up a balance. Are we one of them?**

Yes, that arrangement is invoiced billing. An organization is on invoiced billing when Anthropic sends it invoices for its API usage and it doesn't purchase prepaid credits.

The distinction matters for Linked billing, the Claude Platform OAuth app feature (in beta) that lets customers link their organizations to your app. An invoiced organization's app skips Anthropic's review and the domain proof when it's published. It still begins in testing with the usual test-user and spend-cap rules. An organization that buys prepaid credits doesn't fit the definition, so its app goes through domain proof and review.